**Q: I've just finished a DMCA matter and need to move over to a trademark file for a different client. What actually happens when I change matters in Anthropic's ip-legal plugin?**

You use the `switch` subcommand of the ip-legal plugin's matter-workspace skill (claude-for-legal repository), giving the slug, the short lowercase-hyphenated name of the matter:

```
/ip-legal:matter-workspace switch acme-trademark-2026
```

It works in three steps. First it confirms that `matters/<slug>/matter.md` exists; if the file is missing, it offers `/ip-legal:matter-workspace new <slug>` instead. Next it edits the `Active matter:` line in the practice-level CLAUDE.md, the plugin's practice profile, so that it reads `Active matter: <slug>`. Last, it shows you the matter.md summary so you can confirm that you are on the right matter.